**What happens if my script deletes the only remaining admin? Are we locked out?**

The Admin API refuses the request. Anything that would leave your Claude Console organization without an admin returns a 400, and `error.details.error_code` is `cannot_remove_last_rbac_role`.

The fix is a matter of order. Make someone else an admin first, for example by changing a member's role, and then retry the removal:

```
POST   /v1/organizations/users/{user_id}    give the new person the admin role
DELETE /v1/organizations/users/{user_id}    remove the old admin
```

Both steps need a credential that can manage admins, such as an access token that an admin gets by signing in with the `ant` CLI. A federation rule's token won't work here.